**Q: For Zoom Contact Center routing profiles, I believe one read scope handles both fetching a single profile and listing them. Have I got that right?**

Yes, within each profile type. According to the granular OAuth scopes reference in the Zoom plugin for Claude, a partner-built plugin in Anthropic's knowledge-work-plugins repository, Get an agent routing profile and List agent routing profiles both use `contact_center:read:agent_routing_profile:admin`. The consumer equivalents both use `contact_center:read:consumer_routing_profile:admin`.

The two types keep separate scopes. Consumer routing profiles use the resource `consumer_routing_profile` and agent routing profiles use `agent_routing_profile`, and each has read, write, update and delete `:admin` variants. Create a consumer routing profile, for example, maps to `contact_center:write:consumer_routing_profile:admin`.